**Biggest Claude model for multilingual, always?**

*After years of NLP work my instinct says multilingual means top tier, no debate. For a live chat in Italian and Swahili, is there anything else to weigh?*

Two things: cost and latency. Every Claude model has multilingual support, so comparing model tiers means balancing multilingual quality against what each tier costs and how quickly it responds.

The balance can differ per language. On Global-MMLU (zero-shot, adaptive thinking at `max` effort), Claude Haiku 5.5 keeps 97.7% of its English score in Italian and 94.0% in Swahili. Claude Sonnet 5.6 keeps 99.0% and 97.7% of its own English score. Read such figures within a model, because they aren't meant for ranking models, and treat differences under about 1 percentage point as noise. Then test the candidate tiers in both languages.